Beyond its five standard steps, `/claude-api preserved-thinking-migration` makes one extra comparison for projects that have an eval. It compares scores and token usage with and without dropped `thinking` blocks. The comparison depends on the eval already existing in your project. This subcommand is part of the `claude-api` skill in Claude Code, and its main job is finding and fixing edits to the `system` prompt, `tools`, or earlier messages that invalidate `thinking` blocks under preserved thinking.